The funding-digest skill of the S&P Global plugin in anthropics/financial-services relies on a nested skill, meaning another skill file it tells Claude to consult, to build its one-slide PowerPoint briefing. Before generating the PowerPoint, Claude is told to read `/mnt/skills/public/pptx/SKILL.md`. It is also told to read that skill's sub-reference, `pptxgenjs.md`, for creating a slide from scratch.